A booking system, a CRM (customer relationship management system), a customer portal, a dashboard or an internal tool can each be built as a custom application from Claude. So can sites such as a blog, a portfolio, a landing page or a business website. These project types are the ones named in the Claude marketplace listing for the plugin that enables them, Macaly Cloud.